A restricted Claude API call may still succeed from sandbox code in Claude Managed Agents (beta), and that success is not a reason to leave it in place. Most of the errors for `limited` cloud sandboxes roll out gradually, beginning December 14, 2026, so they do not all reach every sandbox on that day. Before then, a call is rejected under these rules only if its error carries the label "already fails". Developers should relocate every listed call out of the `limited` sandbox regardless of its present result.